The SEC compliance checklist in Anthropic's Claude for Financial Advisors plugin flags the pattern of "will" followed by an outcome in client-facing content. Its examples are "will outperform" and "will grow." For such statements it prefers three alternatives: "designed to," "seeks to," and "historically has." The pattern is one of the checklist's language red flags, which apply to any audience and any channel, in a snapshot of the rules dated July 2026.